Diego keeps his bakery's ordering website in a Bitbucket repository. He wants to describe a change from his phone, have Claude pick up the code remotely, and get back a pull request he can approve on the bus.

Claude Code cloud sessions, available from the **Code** tab in the Claude app among other places, can do this flow, but with a platform restriction: cloning a repository in Anthropic-hosted environments requires GitHub, and so does creating a pull request. For the full clone-and-pull-request experience, Diego's code has to be on GitHub, with GitHub connected so sessions can clone it and push branches.

If he stays on Bitbucket, he can still send the repository to a cloud session as a local bundle by setting `CCR_FORCE_BUNDLE=1`, but that session can't push results back to the Bitbucket remote.